**Q: I work in sales and saw "Salesforce in Claude" mentioned. What is it?**

Salesforce in Claude is an offering featured in the Claude Marketplace, at claude.com/marketplace. It brings Salesforce data and intelligence into conversations with Claude; the marketplace's wording is "Bring Salesforce data and intelligence into every conversation." The Claude Marketplace, where it appears, is organized around three activities for teams: adding plugins that connect apps, data and tools to Claude, buying Claude-powered agents and products from Anthropic's partners, and scaling with certified service partners.